**Q: I added my MCP server to the config file and hit save while Claude for Desktop was open. I expected it to pick up the change on its own. Did I skip something?**

Yes, Claude for Desktop needs to be restarted after you save `claude_desktop_config.json`, the file whose `mcpServers` key lists your Model Context Protocol (MCP) servers. Check the app's version too. If you already had Claude for Desktop installed, make sure it is updated to the latest version before testing a server. The latest version is available at https://claude.ai/download.

The order is to install or update the app, add the server to the configuration file, save, and restart. The MCP UI elements only appear if at least one server is properly configured, so recheck your entry if they are still missing.